Returns-analysis, a private equity skill in Anthropic's anthropics/financial-services repository, is intended for three uses: sizing up a deal, stress-testing assumptions, and preparing returns exhibits for an investment committee (IC). Its description lists the phrases that trigger it: "returns analysis", "IRR sensitivity", "MOIC table", "what's the return at", "model the returns" and "back of the envelope". IRR stands for internal rate of return and MOIC for multiple on invested capital.